**`hydrate()` in the Zoom plugin's Contact Center web example**

`hydrate()` is an async function that runs at startup in the Contact Center web example of the partner-built Zoom plugin for Claude (anthropics/knowledge-work-plugins). It requests the engagement context and the engagement status in parallel through `Promise.all`. After both arrive, it sets `currentEngagementId`, calls `ensureState` (the helper that creates default state for an engagement that has none) if there is an ID, and calls `render` with the ID and the status.

```javascript
async function hydrate() {
  const [ctx, status] = await Promise.all([
    zoomSdk.callZoomApi("getEngagementContext"),
    zoomSdk.callZoomApi("getEngagementStatus"),
  ]);
  currentEngagementId = ctx?.engagementContext?.engagementId || "";
  if (currentEngagementId) ensureState(currentEngagementId);
  render(currentEngagementId, status?.engagementStatus?.state);
}

hydrate();
```